Jonah coaches a youth soccer team and has never set up any way for his assistant to pay. One evening he types into Claude Duet, "Order a set of training cones," unsure whether he should have configured something beforehand.

Claude Duet, a research preview for Pro and Max plans in the US, suggests connecting Shop Pay when a request needs a payment. Shop Pay is Shopify's wallet, and connecting it lets Claude Duet pay for purchases Jonah approves. His request for cones is the kind that brings up the suggestion.

Connecting involves signing in to his Shop Pay account and approving access. He can also start on his own, by selecting his avatar in Claude Duet, selecting the option to connect payments, and choosing Shop Pay. Once it's connected, Claude Duet is designed to ask him before each purchase.